Mireille runs a one-person web shop and has a coding job that never gets finished in a single pass. She gives Claude the task, looks at the result, and then types the very same request again. After the fourth round she wonders whether something could do the repeating for her.

Ralph Loop, a plugin listed in the Claude plugin marketplace, is built around that kind of repetition. It implements what is called the Ralph Wiggum technique: Claude is run in a while-true loop, a loop that keeps going around, with the same prompt each time until the task is complete. The listing describes the result as "continuous self-referential AI loops for interactive iterative development." For Mireille, this means writing the prompt once and having Claude work on that one task repeatedly until completion.